Prompt caching, within a Claude cost-reduction search, counts as configuration and not as a lever to be searched over. Its role is that of a gate: the accuracy of every cost measurement in the search depends on the cache being healthy. The dominant way it fails is silent invalidation, where cached content stops being reused and nothing announces the change.